A restaurant group's regional manager keeps hearing that "everyone is quitting," but he can't tell whether the problem is resignations, dismissals, or the loss of a few strong cooks. He wants measures that separate these.

The retention metrics in the people-report skill, from Anthropic's human-resources plugin in the knowledge-work-plugins repository, address this. There are four. Overall attrition rate counts voluntary plus involuntary departures, so it includes both resignations and dismissals. Regrettable attrition rate is listed separately, and it concerns the departures the business would have preferred to avoid, such as those cooks. Average tenure shows how long people stay. Flight risk indicators point to where further departures may come. To get a turnover analysis by team, he uploads a CSV with start dates and, where applicable, end dates, and runs:

```
/people-report attrition
```